**Decision Guide: What `crm-autopilot` Does with a Deal Field During Cleanup**

Cleanup is the only path on which the `crm-autopilot` skill, part of Anthropic's Small Business plugin, writes to HubSpot deal fields. What happens to a problem that it finds depends on which field is involved.

**If the field is `hs_next_step`, `closedate` or `amount`,** the skill proposes an update and writes it only with explicit user approval. It flags `amount` when a recent email or meeting implies a change, and it flags `closedate` when the date is outdated. For `hs_next_step`, it reads the current value and proposes updates.

**If a participant is missing from the deal,** the skill proposes adding that person as an associated contact. The association is written only with approval.

**If the field is `dealstage`,** the skill flags the discrepancy and stops there. The stage is read-only during cleanup and is never changed.

**If the field is `hubspot_owner_id`,** the skill displays it to the user and never changes it.

**If the field is `pipeline` or any custom property,** no write is allowed. The skill's rules put `dealstage`, `pipeline`, `hubspot_owner_id` and all custom properties in one group that it must never write during cleanup, because they are owner-managed.

**If the issue doesn't fit a field update,** the skill can flag it for future review by writing a HubSpot Note, activity type `NOTE`, with the text in `hs_note_body`. It is told to stay within HubSpot's standard engagement vocabulary and not to invent a custom activity type.